A software company that runs Claude for its customers may want those customers to pay Anthropic themselves, without collecting their API keys. Anthropic supports this with an OAuth flow: each customer connects its Claude Console organization to the company's app, the company stores a connection ID in place of a key, and the charges go from Anthropic straight to the customer. The feature is called linked billing, and it is in beta.